**Full prefix support on Amazon Bedrock, by model family**

The prefixes `global`, `us`, `eu`, `jp` and `au` begin an Amazon Bedrock inference profile ID and set where AWS routes the request. All five work with these base IDs:

- Claude Opus 5.5, 4.8, 4.7: `anthropic.claude-opus-5-5`, `anthropic.claude-opus-4-8`, `anthropic.claude-opus-4-7`
- Claude Sonnet 5.5, 4.6, and the deprecated 4.5: `anthropic.claude-sonnet-5-5`, `anthropic.claude-sonnet-4-6`, `anthropic.claude-sonnet-4-5-20250929-v1:0`
- Claude Haiku 5.5, 4.5: `anthropic.claude-haiku-5-5`, `anthropic.claude-haiku-4-5-20251001-v1:0`

AWS adds prefixes over time, so its model cards may differ.